Dispatchers at a courier firm ask an assistant to replan routes. Claude may need to check traffic, then a driver's schedule, before answering. The developer runs those lookups in a hand-written loop and wants dispatchers to read Claude's words live on every round, but each round also needs the whole reply to decide what happens next.

In the Claude API's TypeScript SDK this pattern is the streaming manual loop: an agentic loop that combines `stream()` and `finalMessage()` with a tool-use loop. Each round opens a stream for live display, then awaits the complete `Anthropic.Message`:

```typescript
// One round; params holds the request (model "claude-opus-5-6", messages so far)
const stream = client.messages.stream(params);
stream.on("text", (text) => process.stdout.write(text));

const message = await stream.finalMessage();
if (message.stop_reason === "tool_use") {
  // Run the requested tool, extend the conversation, start the next round
}
```

The SDK's tool runner, used with `stream: true`, is the other way to stream alongside tool use.